If a future revision of the Agent Skills specification breaks compatibility with the earlier skill format, Model Context Protocol (MCP) clients that consume skills have obligations of two strengths. Honoring whatever backwards compatibility mechanisms Agent Skills supplies is a MUST. Continuing to support the format as it stood before the break is a SHOULD. Both requirements are written in the Skills Extension, SEP-2640, created on 2026-04-23 and preserved as a Final record, with the current MCP specification authoritative for later changes.